**Q: Users upload photos, PDFs and spreadsheets of any size, and my input costs are all over the place. What helps?**

Handle each kind separately on the Claude API. Downscale images to what the task actually needs. For tables and PDFs, use the Files API together with code execution, where a sandbox does the extracting or computing. Leave code execution off when there is nothing to extract or compute, because then the sandbox only adds tokens.

The "any size" part is a different problem. For unbounded user-supplied input, use token counting as an ingestion gate, so you check how many tokens an input holds before you accept it into a request.